Sandbox execution, as recommended in Anthropic's Zero Trust for AI Agents guide, runs tools in container sandboxes and/or microVMs with restricted network access, limited file system mounts and syscall filtering. The guide pairs it with rate limiting and spending controls against resource exhaustion attacks, and, where possible, circuit breakers that halt tool execution when usage exceeds defined thresholds or, with attribute-based access control (ABAC) in place, deviates from approved baselines. It cautions that rate limits are friction, not barriers: they buy time but do not stop a determined agentic attacker.